**Q: I thought `messages.parse()` in the Claude TypeScript SDK only worked with Zod. I have a plain JSON schema. Am I stuck?**

Zod isn't required. Import `jsonSchemaOutputFormat()` from `@anthropic-ai/sdk/helpers/json-schema`, wrap your schema with it, and pass the result as `output_config.format`. This uses structured outputs, so Claude's response follows the schema, and you read the parsed value from `response.parsed_output`:

```typescript
import { jsonSchemaOutputFormat } from "@anthropic-ai/sdk/helpers/json-schema";

const client = new Anthropic();

const response = await client.messages.parse({
  model: "claude-opus-5-6",
  max_tokens: 1024,
  messages: [{ role: "user", content: "Extract the name: John Smith wants a demo." }],
  output_config: {
    format: jsonSchemaOutputFormat({
      type: "object",
      properties: { name: { type: "string" } },
      required: ["name"],
      additionalProperties: false
    } as const)
  }
});

console.log(response.parsed_output);
```

The call is `client.messages.parse()`, with the helper supplying the format object for you.